**Q: I always assumed the instructions Anthropic gives Claude Haiku 4.5 in the chat app were secret. Is there any legitimate way to read them?**

They are public. Those instructions are called the system prompt, and Anthropic publishes the one that Claude Haiku 4.5 uses on claude.ai and in the Claude apps. You'll find it among the release notes in the Claude Platform documentation, on the system prompts page, which has an entry for this model:

https://platform.claude.com/docs/en/release-notes/system-prompts/overview#claude-haiku-4-5

The published text is described as the prompt for claude.ai and the Claude apps, so read it with that scope in mind. Don't confuse it with the similarly named system card, a separate Anthropic document about Haiku 4.5's safety evaluations and deployment decisions.